**How Claude Code's MCP support grew in June and July 2025**

MCP is the open standard through which Claude Code connects to servers that offer tools and resources. Over four releases in mid-2025, Claude Code extended how it reached those servers, how it authenticated to them and how much it showed about them.

Connections came first. Version 1.0.18 (June 9, 2025) added auto-reconnection for MCP connections over SSE when they disconnected. Nine days later, version 1.0.27 (June 18, 2025) added support for Streamable HTTP servers.

Authentication arrived in two steps. With 1.0.27, remote MCP servers of both kinds, SSE and HTTP, gained OAuth support. Version 1.0.35 (June 25, 2025) followed with support for MCP OAuth Authorization Server discovery.

Visibility improved through the `/mcp` slash command. Version 1.0.18 gave it a detailed display of MCP server tools, and version 1.0.44 (July 7, 2025) added tool annotations and tool titles to the view. The 1.0.44 release also began supporting `resource_link` tool results.

MCP resources became reachable from the prompt as well: 1.0.27 let a user @-mention them, that is, refer to them with an `@` reference. File mentions reached a new place the following week. In 1.0.30 (June 24, 2025), custom slash commands gained the ability to @-mention files, along with running bash output and enabling thinking with thinking keywords.

| Capability | Version that added it |
|---|---|
| SSE auto-reconnection, tool details in `/mcp` | 1.0.18 |
| Streamable HTTP, OAuth for remote servers, @-mentioned resources | 1.0.27 |
| OAuth Authorization Server discovery | 1.0.35 |
| `resource_link` results, annotations and titles in `/mcp` | 1.0.44 |